Async tools in Claude Managed Agents, the beta feature that lets an agent keep working while tool calls run, are not eligible for zero data retention (ZDR). The one exception is self-hosted Managed Agents under Legacy ZDR. Sessions are stateful resources, and a session's transcript persists until you delete it.